A volunteer who handles communications for a community garden wants a narrated explainer about how plots are assigned. The group has almost no money, and he worries that generating a spoken voice will run up a bill that he never agreed to.

The Video Creation Skills plugin for Claude handles voices in a way that answers his worry. By default, it voices videos with a free local voice, so the narration carries no voice charge if he keeps that default. Paid voices exist as an option, with a condition attached: the plugin uses them only after the user approves the cost. If the volunteer gives no such approval, the plugin does not use a paid voice for his explainer. If he later wants one, his approval of the cost has to come first.